Risk Factors (part VIII) and Recommendation (part IX) close the investment committee memo format in the ic-memo skill of Anthropic's anthropics/financial-services repository. Risk Factors is 1 page: it ranks key risks by severity and likelihood, gives mitigants for each risk, and flags deal-breaker risks if there are any. Recommendation makes a clear call of Proceed, Pass or Conditional proceed and states the key conditions or next steps.